**How do I find out which Claude models I can actually call through the API?**

Ask the API itself. The Claude API has a List Models endpoint, `GET /v1/models`, whose response lists available models and tells you which ones you can use in the API. The ordering is by recency, so models released more recently come first.

```bash
curl https://api.anthropic.com/v1/models \
    -H 'anthropic-version: 2026-10-21' \
    -H "Authorization: Bearer $ANTHROPIC_API_KEY"
```

Each entry in the returned `data` array describes one model, including its `id` and `display_name`. Reading the top of the list is a quick way to see the newest releases.